The Compliance API activity `claude_insights_report_attribution_viewed` covers three situations involving a Smart Report. In the first, the report was viewed or downloaded with its usage findings attributed to individual, identified members of the organization. In the second, one session that the report lists was inspected from that attributed rendering. In the third, an organization admin was shown which members one of the report's recommendations suggests. The default rendering of a Smart Report, by contrast, identifies no member.